**Sharing /on-brand workspace-wide**

The /on-brand skill, a reusable command built in Claude Cowork from a team's brand docs, carries the tokens, type scale, voice rules and refusal list (the off-brand patterns it declines). Sharing it workspace-wide means marketing, product, sales and support all generate from the same system. The design team then stops acting as the brand police after the fact.